# What a Claude Science project carries into Claude

Claude Science (beta) has moved from a standalone desktop app into Claude. Work from the app is added at claude.ai/move-claude-science, where you choose which projects to copy. Each chosen project arrives as a classic project in Claude, and Claude Science can be used inside it.

Four kinds of content travel with a project: its chats, its saved files, its instructions and its project memory. Saved files include figures and PDFs, along with a record of how each was made wherever the app saved one. Organizations with HIPAA compliance enabled get less. Their skills, Specialists and memories, project memory included, stay behind, and so does what their code printed, unless something that comes over repeats it.

A moved chat can be continued from the point where it stopped, except in organizations that use Claude Science in Cowork only. A very long chat displays its first and newest messages, and its full text is stored as a file in the project. Any chat that can't be added as a chat becomes a text file in its project.

Project memory behaves differently depending on the chat. Claude uses it in new chats in the project, but in a moved chat Claude can read it and can't add to it. Starting a new chat in the project is the fix when memory is off in a moved chat, and it is also the way to use a moved file larger than 30 MB.

Size can change a project's shape. One with more than about 2,000 files or 10 GB may arrive as several projects, marked "(older chats)" or "(more files)" after the name.